**Q: As I understand it, embedding a Zoom web SDK always means putting it in an iframe on some other domain. Correct?**

No, that is only one of three options. The Web SDK Embedding guide in the Zoom plugin for Claude (a partner-built plugin in Anthropic's knowledge-work-plugins repository) lists these ways to embed a Zoom web SDK:

| Option | Where the SDK runs |
|---|---|
| Same-origin | Loaded in the main page |
| iframe (same-origin) | In an iframe on the same domain |
| iframe (cross-origin) | In an iframe on a different domain |

So you can load the SDK directly in your main page with no iframe at all, place it in an iframe served from your own domain, or place it in an iframe served from a different domain. The arrangement you described is the cross-origin iframe.